Ingrid administers internal automation at an engineering firm. For each finished agent run, she wants a log line stating how the agent's tools were set up, and so far she has asked developers to type it in by hand.

The data arrives when the session is archived. Archive Session, a beta endpoint of Claude Managed Agents at `POST /v1/sessions/{session_id}/archive`, returns a session whose `agent` object has a `tools` list. The example response holds one toolset there:

```json
"tools": [
  {
    "configs": [],
    "default_config": {
      "enabled": true,
      "permission_policy": {
        "type": "always_ask"
      }
    },
    "type": "agent_toolset_20260401"
  }
]
```

The toolset's type is `agent_toolset_20260401`. It carries a `configs` array, empty in this example, and a `default_config` with `enabled` set to `true` and a `permission_policy` of type `always_ask`. Ingrid's logger can read those values straight from the response.